**Stripping a `web_fetch` domain down to its hostname**

Only the hostname belongs in a `web_fetch` domain list in Claude Managed Agents (beta header `managed-agents-2026-04-01`). Remove `https://` from the front, `:443` from the end, any leading `*.`, and any path such as `/*`. Schemes, ports and wildcards are refused for `web_search` too, although that tool may keep a path suffix. These Python values show the correction for `blocked_domains`, and `allowed_domains` follows the same format:

```python
# Rejected
{"name": "web_fetch", "blocked_domains": ["example.com:443"]}
# Accepted
{"name": "web_fetch", "blocked_domains": ["example.com"]}
```